`agent_identity.published_key_files` (`CMA_AGENT_IDENTITY__PUBLISHED_KEY_FILES`) holds paths of additional PEM public keys that a self-hosted Claude Managed Agents deployment includes in the key set for its agent tokens. It has no default and is meant for rotating the signing key. The server does not start signing with a key because it appears in this list. Editing the list also leaves your web host unchanged until you pass the list to `export-issuer` and publish the resulting files again.